**The shape of `tool_embeddings`**

`tool_embeddings` is the NumPy array that stores the tool vectors in the Claude Cookbook's Python recipe "Tool search with embeddings". After the 8-tool demo library is embedded with SentenceTransformer's all-MiniLM-L6-v2 model, its shape is `(8, 384)`. Each row belongs to one tool, and each embedding has 384 dimensions. The recipe prints the two numbers separately:

```python
print(f" - {tool_embeddings.shape[0]} tools")
print(f" - {tool_embeddings.shape[1]} dimensions per embedding")
```